# Team conventions: thinking and effort in Go requests to Claude

These rules cover every `anthropic.MessageNewParams` that our services send through the Anthropic Go SDK. "Thinking" is Claude's internal reasoning, and "effort" is the setting, `Effort` under `OutputConfig`, used for cost-quality control.

**Rule 1. Choose the thinking mode from the model generation.** Fable / Mythos 5/5.1/5.2, Opus 4.6+ and Sonnet 4.6+ get adaptive thinking, in which the model sets its own amount of reasoning:

```go
adaptive := anthropic.ThinkingConfigAdaptiveParam{Display: anthropic.ThinkingConfigAdaptiveDisplaySummarized}
thinking := anthropic.ThinkingConfigParamUnion{OfAdaptive: &adaptive}
```

Older models get a token budget through `anthropic.ThinkingConfigParamOfEnabled(N)`. Keep `N` at 1024 or above and strictly below `MaxTokens`.

**Rule 2. Never read a missing `Thinking` field as "off" without checking the model.** That reading held for Opus 4.7 and Opus 4.8. It is wrong for Claude Opus 5, where omission runs adaptive thinking. A request moved between those models changes behavior even though its `Thinking` code is untouched.

**Rule 3. Review effort whenever the model changes.** The default is tied to the model. Claude Opus 5 starts at `high`, while Claude Opus 5.5, Claude Opus 5.6 and Claude Sonnet 5.6 start at `medium`. A service tuned on Claude Opus 5 with no explicit effort therefore moves from `high` to `medium` when it switches to any of those three. Set `Effort` explicitly if the level matters to the feature.

**Rule 4. On always-thinking models, reduce rather than disable.** Claude Opus 5.6, Claude Sonnet 5.6 and Claude Opus 5.5 answer the union's `OfDisabled` variant with a 400 at any effort. A path that needs only light reasoning on one of them lowers `Effort`.